Yuki's migration agent summarizes its own history in her code and starts a fresh context several times per job. She has been typing "about 120,000 tokens left" into the prompt to carry the overall allowance from one context to the next.

The beta Claude Messages API has a structured place for that: `output_config.task_budget`, which configures token budget tracking across contexts. Its `type` is `"tokens"`, the only type currently supported. `total` is the token budget across all contexts in the session, with a minimum of 1024. The optional `remaining`, minimum 0, holds the tokens left in the budget and serves to track usage across contexts when compaction is implemented client-side.

```json
{
  "output_config": {
    "task_budget": {"type": "tokens", "total": 300000, "remaining": 120000}
  }
}
```

If Yuki omits `remaining`, it defaults to `total`.